**`--format` values in the `ant` CLI**

`--format` is the global flag that sets how `ant`, the Claude API's command-line tool, prints a response. It accepts seven values: `auto`, `json`, `jsonl`, `yaml`, `pretty`, `raw`, and `explore`. Both `auto` and `json` print indented JSON. `pretty` draws a box around the response for people to read, and what it prints isn't JSON.